Version 19.9903.0 of the Claude desktop app must be on every computer in the organization before an admin takes one particular step in Claude Desktop on third-party (3P), the version that routes inference through the organization's own provider. Once all computers have it, the admin adds a set of new permissions to scope, the Microsoft 365 connector's setting for choosing what users can use. Per the Dec 10, 2026 Claude changelog, those permissions are what turn on OneNote in the built-in connector.